`roles/claude.admin` matters in two places on Claude Models on Google Cloud (Anthropic managed), the Claude API that Anthropic runs and you reach through a Google Cloud project. For API traffic, it alone among the three predefined IAM roles permits usage calls, cost calls, and calls to the Safety Cases API (beta). In the Claude Console, it's the role you must open the Console with to enable HIPAA readiness. That configuration is permanent, so not even an administrator can reverse it.